Race organisers want a results spreadsheet after each marathon, so a Go service has Claude run code that writes one. The developer sees the tool result in the response but cannot find the file, and her handler reads stdout without checking what kind of result arrived.

With `CodeExecutionTool20260521Param` in the Anthropic Go SDK, the result is a `BashCodeExecutionToolResultBlock`. Its `Content` is a union that holds either a result or an error, so `b.Content.Type` comes first. Files Claude wrote sit one level down, in `b.Content.Content`, with one `FileID` each:

```go
case anthropic.BashCodeExecutionToolResultBlock:
    if b.Content.Type == "bash_code_execution_result" {
        for _, output := range b.Content.Content {
            fileIDs = append(fileIDs, output.FileID)
        }
    } else {
        fmt.Println("error:", b.Content.ErrorCode)
    }
```

Each ID is then passed to `client.Files.Download(ctx, id, anthropic.FileDownloadParams{})`.